**Controls for limiting data from the self-hosted Agent Proxy**

The self-hosted Agent Proxy for Claude Code sessions runs in your network, but it still sends Anthropic some data from the requests those sessions make. An administrator has three tools for reducing that data. Redacting or stripping acts on header and query values. A request hook acts on whole requests and can stop the proxy from sending them to Anthropic. Keeping secrets on the proxy's side, with a secret reference, acts on credentials. Each tool has limits: redaction skips request paths, for example, and the hook doesn't run for `api.anthropic.com`.